**Asking a side question without growing the history**

Partway through a Claude Code task, you may want a fast answer to a small question while leaving the conversation's history exactly as it is. Claude Code has a command for this: the question gets answered, and the history gains nothing from the exchange. That command is `/btw`, and it's intended for quick questions.